**Code review: moving a report summarizer to Claude Opus 5.5**

The app summarizes uploaded reports through the Claude API in Python. It counts the input tokens of each request and sends only those under 200,000. This change moves it to Claude Opus 5.5 from a model earlier than Claude Opus 4.7, whose name is held in `previous_model`.

```python
count = client.messages.count_tokens(model=previous_model, messages=messages)

if count.input_tokens > MAX_INPUT_TOKENS:
    print("This file is too long. Try a shorter one.")
else:
    response = client.messages.create(
        model="claude-opus-5-5", max_tokens=4096, messages=messages
    )
```

**Blocking comment.** The `create()` call was updated and the `count_tokens()` call wasn't. A count holds only for the model named in the counting call, since Claude models don't all split text into tokens the same way. As written, the check measures the report for a model that no longer answers it.

**Why the gap matters.** Claude Opus 4.7 and later models can split the same text into up to about 35 percent more tokens than earlier models. A report counted at 180,000 tokens on the earlier model could reach roughly 243,000 on Claude Opus 5.5. This code would send it, although it exceeds the 200,000 limit.

**Requested fix.** Count every request with the model that will answer it:

```python
MAX_INPUT_TOKENS = 200_000

count = client.messages.count_tokens(model="claude-opus-5-5", messages=messages)

if count.input_tokens > MAX_INPUT_TOKENS:
    print("This file is too long. Try a shorter one.")
else:
    response = client.messages.create(
        model="claude-opus-5-5", max_tokens=4096, messages=messages
    )
```

After the fix, expect that some reports accepted under the old model may be turned away, because their count on the new model is over the limit.